**Retrieve API Key (Claude Admin API)**

Retrieve API Key is an endpoint of Anthropic's Admin API on Claude Platform. Given the ID of one API key in your organization, it returns information about that key. The request must be authenticated with an Admin API key. The response describes the key but never contains the key's secret value. Each call looks up a single key, identified by the `api_key_id` in the request path.